# Forum thread: "My follow-up messages do nothing" (Claude Managed Agents)

**Question.** I run two Claude Managed Agents sessions, and both have gone quiet. I have been nudging them with `user.message`. Session A last showed a tool-use event with `evaluated_permission` set to `ask`, about six hours ago. Session B last showed `session.status_idle` with `stop_reason` `budget_reached`. Neither agent uses async tools. Should I just wait for a timeout?

**Accepted answer.** Waiting will not help either session (each one a single run of your agent), and the two need different fixes.

Session A is holding a tool call for your confirmation. There is no time limit on that pause: a call marked `ask` waits indefinitely until it gets a `user.tool_confirmation`. Your nudges are stuck for a related reason. Since async tools are not in use, the paused call blocks new messages. Send the confirmation now, then change your client so that it answers every `ask` tool-use event as soon as the event arrives.

Session B hit its budget. A client is right to leave its event loop on `budget_reached`, but that `stop_reason` is not terminal, so the session is not finished. It resumes only when the budget is changed or removed, which means more messages will not restart it.

**Follow-up from the asker.** So I should not record B as completed?

**Reply.** Correct. Give `budget_reached` its own status in your records, separate from terminal stops, so that someone can decide whether to change the budget, remove it, or leave the session stopped.